**Q: We set a $20 budget on our deployment as an overall ceiling. Total spend has gone past that. Why didn't it stop?**

A deployment's budget isn't a cumulative ceiling. In Claude Managed Agents (beta), the cap is copied onto each session the deployment starts, so it bounds every run separately. With `max_list_cost.amount` set to `"2000"` (US cents, so $20), each run gets its own $20 cap, and the total over many runs can exceed that figure.

The copying also determines what an edit does. A changed deployment budget applies to sessions the deployment starts afterward, and sessions already running aren't affected. To adjust a running session's cap, update that session's own budget to a value strictly greater than its consumed list cost.